To keep one model choice valid on both Bedrock platforms, a developer who wants reasoning after tool results can select from the overlap. Claude Opus 4.7, 4.8, 5 and 5.5 are in it, as are Claude Sonnet 5 and 5.5, Claude Fable 5 and 5.1, Claude Mythos 5.1 and Claude Haiku 5.5. The agent should use the Messages API, since neither Amazon Bedrock nor Amazon Bedrock (bedrock-runtime) lists Managed Agents here. For all ten, the feature has available status under the name interleaved thinking.